**A setup script that prepares the user's machine**

To spare users some typing, Gonzalo's video-captioning plugin has a setup script that runs `brew install` for a media tool, `git clone` for a helper library, and `npm config set` to adjust npm. His studio has Verified status and wants the plugin in the Claude plugin directory.

The directory's scan refuses a new plugin like this, or an update that adds such a line, under **Installs code in a way the directory can’t check**. Two problems apply to hooks, skills' `` !`…` `` lines, and scripts:

- **Fetching code another way**, such as `brew install` or `git clone`: remove the command. Ship the code in the plugin, or ask people in the README to install it.
- **Changing a package manager's settings**, such as `npm config set`: remove the command.

Gonzalo copies the helper library into the plugin, describes the media tool's installation in his README, and deletes all three lines.